At a veterinary clinic, Sofia maintains an assistant that sets vaccination reminders using Claude on Amazon Bedrock. When her Python reminder function gets bad input, it reports only the word "failed," and she is deciding whether better wording is worth the effort, since no pet owner reads it.

The reader of that message is Claude. Her function is a tool function, meaning code that gets executed when Claude requests it, with the result provided back to Claude. Tool functions should return meaningful errors, because Claude will try to call the function a second time if it gets an error.

Sofia should validate the inputs, raise an error when validation fails, and state what went wrong. For a missing date, her check could read:

```python
raise ValueError("reminder date cannot be empty")
```

Claude then has something specific to work from on its second call.